**Responses in the Zoom plugin's authorization decision flow**

The authorization decision flow in the Zoom plugin's authorization-patterns reference assigns one response to each failed check on an incoming request. No token returns 401 Unauthorized, and an invalid token returns 401 Invalid Token. A token that is missing required scopes returns 403 Insufficient Scope, while a lack of access to the resource returns 403 Forbidden. The flow is a pattern for a developer's own backend in a Zoom integration.